A freelance developer named Tomás is setting up a new laptop and is tired of copying secret tokens into configuration files for every tool he connects. Before linking his app builder to Claude, he wants to know which key he has to generate and where it goes.

With the Lovable plugin for Claude, there is no such key. The plugin bundles the official Lovable MCP server, the component that supplies Lovable's tools to Claude, so the server comes with the plugin. That server is remote, and it uses OAuth 2.1, an authorization standard. Because access goes through OAuth 2.1, the plugin has no API keys to configure. Tomás installs the plugin and then works with its commands, such as `/lovable:build`, without pasting a token anywhere.